The `beta:sessions:events` group of Anthropic's `ant` CLI holds the two subcommands that scripts use with a Claude Managed Agents session: `stream` delivers events emitted after it opens, and `send` posts new ones. They take the place of `ant beta:sessions connect` in scripted work, because the terminal view of that command needs an interactive terminal. Only `ant beta:sessions connect <session-id> --web`, which serves the Console session viewer locally, is exempt from that requirement.

```sh
ant beta:sessions:events send --session-id "$SID" \
  --event '{type: user.message, content: [{type: text, text: "Summarize X"}]}'
```